**We have a pile of half-empty lead records. If I hook ZoomInfo up to Claude, what kind of details can it fill in, and can it help us build new lists too?**

According to ZoomInfo's listing in the Claude marketplace, the ZoomInfo connector does both jobs. It enriches contacts and companies, that is, adds data to their records, with 300+ data points. The examples ZoomInfo names are verified work emails, direct dials, firmographics (descriptive attributes of a company), technographics (information about the technology a company uses) and org structure. For new pipeline, the listing says users can run lead generation and build targeted prospect and account lists. The 300+ figure is ZoomInfo's own claim, and the five named types are examples from that larger set.